**Q: So cim-builder hands me a Word file plus a spreadsheet? I want to confirm before I plan the formatting work.**

Yes, those are the two deliverables. The output step of the cim-builder skill, part of the Investment Banking plugin in Anthropic's anthropics/financial-services repository, specifies a Word document (.docx) with professional formatting for the Confidential Information Memorandum (CIM) itself. Charts and exhibits are embedded in that document. The detailed financials are delivered in a separate Excel appendix. Producing these files is the fourth and last step of the skill's workflow, after gathering materials, structuring and drafting.